How do you put a number on an agent's speed? A solo developer making a camping-gear rental agent on the Claude API has been timing it with the stopwatch on her phone and jotting results in a spreadsheet. She has read advice about faster responses, but she wants working code that shows a repeatable test.

The Claude Cookbook has a notebook on latency optimization for the Claude API:

https://platform.claude.com/cookbook/latency-optimization-latency-optimization

It is runnable, so she can execute it as she reads. The notebook builds a latency eval for a sample agent. Latency is the time a model takes to process a prompt and generate an output, and an eval is a test that measures results. With the eval in place, the notebook applies one technique at a time and checks that output quality stays above a threshold. She can use it as a worked example for her rental agent.